A loop over Claude Message Batches (Messages API requests processed asynchronously) can exit, and the Go program still has to learn whether the listing failed. The familiar `x, err :=` form is no help here, since `client.Messages.Batches.ListAutoPaging` hands over an iterator and nothing else. The place to look is the iterator's own `Err()` method, called below the loop.

```go
count := 0
iter := client.Messages.Batches.ListAutoPaging(ctx, anthropic.MessageBatchListParams{Limit: anthropic.Int(20)})
for iter.Next() {
    count++
}
if err := iter.Err(); err != nil {
    log.Fatal(err)
}
fmt.Println(count)
```